An amateur observatory has a telescope-scheduling script on a machine with no public address, and a club member wants a Claude agent to book viewing slots through it. He hopes Anthropic can run the tool for him and remove the networking problem.

MCP tunnels on Claude Platform cover the networking part only. A tunnel routes traffic to MCP servers inside a private network and does not host them, so having one or more MCP servers running in that network is a prerequisite. The club first needs its scheduling tool running as an MCP server on its own machine, and the tunnel then gives the agent a path to it.

Access is a second prerequisite. The feature is in research preview, and trying it means requesting access at `claude.com/form/mcp-tunnels`.